A thinking block is the encrypted record of reasoning that Claude may produce while working on a response through the Messages API. On Claude Mythos 5.2, Claude Fable 5.2, Claude Sonnet 5.5, and Claude Haiku 5.5, a thinking block can only be read by the account that created it or by an account linked to that one. Linking happens automatically among accounts in the same Claude Platform parent organization, AWS organization, or Google Cloud organization.